**I thought being an Enterprise Admin API key was enough, but listing Claude Academy enrollments says "Missing required scopes". What's missing?**

The key type is one requirement, and its scope (the permission it carries) is another. Reading Claude Academy enrollments through the Admin API requires the `read:academy` scope. When the key lacks it, `GET /v1/organizations/academy/enrollments` returns a 403 whose message has this form:

```
Missing required scopes. Got: {scopes} Needed: {scopes}
```

To solve it, create a key that has the `read:academy` scope and send your request with that key. A 403 here differs from a 401, which means that the key isn't an Enterprise Admin API key, was disabled or deleted, or was sent only in part.